Two numbers were attached to each prompt version of a smart-thermostat voice helper: a training score copied from `summary.json` and a hand-computed intent accuracy. In the eval report the training score shows up as entered, while the accuracy differs from what the developer typed.

This follows from how the hillclimb report treats `variants[].metrics` in the hillclimb state schema (v2). A variant is one version under comparison, and its `metrics` field is purely a fallback. The renderer uses it for a metric that never appears in any example's `scores`, such as a `train_score` pulled from `summary.json`. Once a metric does appear per row, the per-variant value is ignored and the aggregate is computed from `examples[].results`. Intent accuracy was graded case by case, so the typed figure lost out. To change it, the developer has to correct the per-row `scores`, not the variant-level entry.